**`BetaDreamOutput` and `BetaDreamMemoryStoreOutput`**

`BetaDreamOutput` is an entry in a dream's `outputs` in the Claude API's beta Dreams feature, and it references the memory store holding the dream's result. `BetaDreamMemoryStoreOutput` describes that memory store as an entry in `outputs`. A dream is an asynchronous job that uses past sessions to produce a reorganized version of a memory store.